**Q: I have the ID of one of our organization's project tag keys. Which Claude API call gives me that one key back?**

Use Get Project Tag Key, which is `GET /v1/organizations/apps/project_tag_keys/{project_tag_key_id}`. Put the ID in the path and the response is that single project tag key, one of the keys your organization defined in claude.ai.

The endpoint belongs to the Admin API for project tags, in beta for eligible Claude Enterprise organizations. Authenticate with an organization-level Admin API key that has the `read:project_tags` scope, and send the header `anthropic-beta: ce-project-tags-2026-10-09`. The full URL looks like this:

```
https://api.anthropic.com/v1/organizations/apps/project_tag_keys/$PROJECT_TAG_KEY_ID
```